**Our remote MCP server runs over SSE and needs users to sign in. Is that still acceptable for Anthropic's directory?**

SSE is allowed for the time being, but it will be deprecated in the future. The Anthropic Software Directory Policy says remote MCP servers should support the Streamable HTTP transport, so plan to add it.

The sign-in rule is firmer. A remote MCP server that connects to a remote service and requires authentication must use secure OAuth 2.0 with certificates from recognized authorities.

If you also ship a local MCP server, a separate requirement applies to it: it must be built with reasonably current versions of all its dependencies, including the packages in `node_modules`.